`type: "mcp_tool"` is a Claude Code hook type that arrived in version 2.1.118 (April 23, 2026). It let a hook invoke an MCP tool directly. MCP is the open standard through which servers expose tools to Claude Code, and this hook type made those tools callable from a hook definition.

```json
"type": "mcp_tool"
```